An on-call engineer at a media streaming company tried to remove an old bucket from the company's Claude organization and got an error back. He assumes that nothing happened, which may be wrong.

In the Claude API, a bucket registered from the organization's own cloud account is External Storage. When Delete External Storage returns a 400 on storage that is `draining`, that delete may have started a removal that can't be undone. To find out, he gets the storage and looks at one field:

```
GET /v1/organizations/external_storage/{external_storage_id}
```

If `status.removal_started` is true, removal has begun, and he finishes it by deleting the storage again later with the same request as before:

```
DELETE /v1/organizations/external_storage/{external_storage_id}
```